**How does the computer-use-best-practices quickstart drop old screenshots without wrecking the prompt cache?**

It prunes in steps rather than on every turn. The default in this claude-quickstarts demo is `cfg.image_prune_strategy = "interval"`, implemented in `computer_use/formatters.py`. The number of kept images starts at `cfg.image_prune_min`, climbs to the following ceiling, and then drops back:

```
cfg.image_prune_min + cfg.image_prune_interval - 1
```

For `cfg.image_prune_interval` consecutive turns, the same old images are replaced by the same placeholder text. The request prefix therefore stays identical, which is what prompt caching needs, and the cache keeps hitting. You pay for one cache write every `cfg.image_prune_interval` turns rather than one per turn. With the defaults of 3 and 40, the count runs from 3 up to 42.